A freelance developer named Tomás is setting up security scanning for two client projects. He has never written the scanner's settings file by hand, and the two projects differ: on one he prefers command-line tools, while on the other he works with containers.

The StackHawk HawkScan plugin for Claude Code, listed in the Claude marketplace, covers both parts of his problem. According to its listing, the plugin generates `stackhawk.yml` configs, the configuration files for HawkScan scans, so Tomás does not have to draft one from a blank page. The listing also says it runs scans via CLI or Docker, meaning either through the command-line interface or through Docker.

For the first client, Tomás can have the plugin generate a `stackhawk.yml` and run the scan through the CLI. For the second, he can choose the Docker route, still working from inside Claude Code.